At a university research lab, Tomás maintains Terraform for the group's Claude Tag channels in Slack. A colleague asks him which field would name a channel's parent when they look at the guest rules, the instructions or the model, and what that value looks like.

The field is `slack_channel_id` inside the `slack_parent_channel` block. In the `anthropic_beta_claude_tag_slack_channel` resource of the Anthropic Terraform provider, currently a public beta, the block appears under `sources.guest_policy`, `sources.instructions` and `sources.model`. In each place the string holds the parent channel's identifier, which starts with `slch_`, and it is read-only.

Tomás points out one detail that is easy to miss. The attribute carries the same name, `slack_channel_id`, as the one in the `slack_channel` block. The enclosing block tells them apart: `sources.guest_policy.slack_parent_channel.slack_channel_id` identifies the parent channel.